The Nansen plugin brings crypto and blockchain intelligence into Claude. According to its marketplace listing, a user asks about a token, a wallet or what Smart Money is doing, and Claude replies using live onchain data from Nansen. That data spans major chains, among them Ethereum, Solana, Base, Arbitrum, BNB Chain, Hyperliquid and Bitcoin.